A print shop's order-intake bot talks to Claude through hand-written HTTP code, without any SDK. The bot is about to run on the shop's own premises at the shop's expense, and the developer wonders which headers must change.

Under Linked billing (Claude Platform OAuth, in beta), the shop has its own OAuth access token, which replaces the operator service account's credential. In a raw request it travels as a bearer token:

```http
Authorization: Bearer <customer access token>
```

The request must not include an `x-api-key` header. Nothing extra is needed to direct the charge: on `/v1/messages` and `/v1/chat/completions`, the access token alone bills the print shop. The developer can leave out both the `anthropic-user-profile-id` header and `billing_policy`, since the token already identifies who pays and can bill no one else.